"Why won't it just detect it?" a systems administrator at a regional newspaper asked. The access rules had been configured days earlier in a console run by a different vendor, and the matching Claude security item had not changed.

Anthropic cannot read every setting. For the ones out of its reach, such as a setting in another vendor's console, Security posture (the claude.ai page that compares an organization's setup with Anthropic's recommended controls) uses manual controls. A person decides their result, and `oauth_conditional_access` is one of them.

Waiting does not help, because no check runs. Someone allowed to attest opens Security posture under Organization settings and saves an attestation, a recorded statement about the control: `completed` if it is in place, or `accepted_risk` or `control_failed` if it is not. With no attestation in effect, the control's result is `not_attested`.